Because Zoom SDK and API names can change from one version to another, the names used in an integration should be checked against the docs or the raw docs before a release goes out. One in-repository location for that check is `raw-docs/developers.zoom.us/docs/meeting-sdk/web/component-view/`. This caution comes from the preflight runbook for Meeting SDK Web Component View, which ships with the Zoom plugin for Claude in the knowledge-work-plugins repository that Anthropic publishes on GitHub.